**What's the smallest Python program that keeps pulling Claude Managed Agents sessions onto my own machine?**

Use `EnvironmentWorker` from `anthropic.lib.environments`, the Python SDK's self-hosted worker (beta). It authenticates with your environment key, which you pass to `AsyncAnthropic` as `auth_token` and to the worker itself:

```python
import asyncio
import os
from anthropic import AsyncAnthropic
from anthropic.lib.environments import EnvironmentWorker


async def main() -> None:
    environment_key = os.environ["ANTHROPIC_ENVIRONMENT_KEY"]
    environment_id = os.environ["ANTHROPIC_ENVIRONMENT_ID"]
    async with AsyncAnthropic(auth_token=environment_key) as client:
        worker = EnvironmentWorker(
            client,
            environment_id=environment_id,
            environment_key=environment_key,
            workdir="/workspace",
        )
        await worker.run()


asyncio.run(main())
```

`worker.run()` polls the queue continuously. Export both environment variables and create `/workspace` first. For shutdown, run it as a task and cancel that task rather than killing the process, so the worker can stop its in-flight work item and upload changed memory files.